Simpler setup or stronger security is the choice a developer faces when authenticating Zoom Video SDK Bring Your Own Storage (BYOS), which writes cloud recordings to the customer's S3 bucket. According to the Zoom plugin's `build-zoom-video-sdk-app` skill in anthropics/knowledge-work-plugins, the easier route is an AWS Access Key. The more secure route relies on IAM role assumption and goes by the name Cross Account Access.